**Q: I don't have my Anthropic key yet. Surely the Rust MCP client is useless until I do?**

You can still test the connection. Connecting to a Model Context Protocol (MCP) server and listing its tools needs no credentials; only querying those tools with Claude does. In the Rust version of the "Build an MCP client" tutorial, the client connects and lists the tools first, then checks the key:

```rust
if std::env::var("ANTHROPIC_API_KEY").map_or(true, |key| key.is_empty()) {
    println!(
        "\nNo ANTHROPIC_API_KEY found. To query these tools with Claude, set your API key:"
    );
    println!("  export ANTHROPIC_API_KEY=your-api-key-here");
    return Ok(());
}
```

An empty value counts the same as an unset one. In either case the client prints the `export` hint and exits without failing, which matches the tutorial's Python and TypeScript clients.